**My teammates open the hillclimb report, see a patch, and ask me why I made the edit. Is there somewhere to put the reasoning next to it?**

Yes. Give the variant a `change_rationale` in the `hillclimb/v2` `state.json`. It is markdown, and `report.html` places it above the variant's `diffs`. The `diffs` object holds two arrays of `{ rel_path, unified_diff }` string pairs. `incremental` compares vN with vN-1 and comes from `change.patch`, while `cumulative` compares vN with the baseline and is recomputed from snapshots.

```json
{
  "id": "v2",
  "change_rationale": "Ask for **one** citation per claim.",
  "diffs": {
    "incremental": [{ "rel_path": "prompt.md", "unified_diff": "..." }],
    "cumulative": [{ "rel_path": "prompt.md", "unified_diff": "..." }]
  }
}
```